**49 overlong attempts scored as wrong in the Claude Cookbooks latency notebook**

Forty-nine task attempts, every one on Haiku 5.5 at `high` effort, lasted more than 60 seconds in the final run of the Claude Cookbooks latency optimization notebook, which was carried out without a time limit. `race.jsonl` preserves them unchanged. The notebook counts them as wrong, because its `run_task()` would have stopped each at 60 seconds with nothing recorded. That scoring comes from reading the file with the notebook's 60-second limit as the stop value:

```python
stop=TIME_LIMIT
```